**Multiple memory stores on one Managed Agents session**

Multiple memory stores, up to 8, can be attached to a Claude Managed Agents session when parts of memory have different owners or access rules. A memory store (beta) is a collection of text documents that persists across sessions. Three arrangements are common. One is a read-only store of standards, conventions, or domain knowledge attached to many sessions, separate from each session's own read-write store. Another is one store per end user, team, or project under a single agent configuration. The third separates lifecycles, such as a store that outlives any session or is archived on its own schedule.